**Q: With strict tools on, is everything Claude generates guaranteed to show up in the response? I size my limits from what I get back.**

No. With Claude API structured outputs, which cover both strict tool use (`strict: true`) and JSON outputs (`output_config.format`), some generated output may never be returned. Even a successful response can hold fewer tool calls than Claude made.

Output that isn't returned can still count toward `max_tokens`, so a limit sized from visible output can be too tight. Allow about twice what you expect: for replies of around 600 tokens, set `max_tokens` near 1,200. If a response stops with `stop_reason: "max_tokens"`, the output may be incomplete and the limit should go up.